A new estimator is about to run a customer request all the way to a price for the first time and asks what paperwork will come out the other end.

The rfq-to-quote skill of the Claude for Manufacturing plugin delivers, in order: the intake form; the open questions as sendable text; the provisional recommendation with what would change it; the geometry estimate for each line, or the reason there is none; the customer-facing quote; the internal cost-basis sheet; and the assumptions and exclusions list. The internal sheet holds an hours-basis table. For each operation it gives the rung (which level of the ladder of routing, actuals, geometry-derived or first principles the hours came from), the path, the cutting-data basis, setup and run, range, variance and drivers.